One parser can handle the response to both a read and an update of a Claude Tag Bundle's GitHub repositories, because the two share a shape. In the Claude Tag API (beta, Claude Enterprise only), adding `acme/web` to the write access list produced the response below, which also shows the untouched read-only list. Its `type` names the object: `bundle_repositories`.

```json
{
  "type": "bundle_repositories",
  "bundle_id": "capp_011CZkZjLP1cWxj5EtMmdgbq",
  "repositories": ["acme-labs/*", "acme/api", "acme/web"],
  "read_only_repositories": ["acme/docs"]
}
```